**Why `"get_weather"` is typed in two places in C#**

The same string shows up on two nearby lines when a weather tool is written the documented way for the beta tool runner, the Claude C# SDK helper that automates the tool loop. Two objects are involved, and each has its own property for the value. One is the nested `BetaTool`, which also carries the `Description` and the `InputSchema`. The other is the enclosing `BetaRunnableTool`, which holds that object as its `Definition`. On both, the property is called `Name`.

```csharp
Name = "get_weather",
Definition = new BetaTool
{
    Name = "get_weather",
    Description = "Get the current weather in a given location.",
    // InputSchema follows
},
```